**Multiagent session: signs that a job calls for one (Claude Managed Agents, beta)**

A multiagent session has a coordinator agent delegate tasks to subagents, each in its own thread with a separate context. It is the better choice over one long single-threaded loop when work divides into independent pieces: several sources to research, many files or records to process, or any request of the form "look into N things, then summarize". It is also the better choice when one piece alone involves enough reading to fill the agent's context.